`allow` and `deny` are the two answers that an application's event loop can give when a Claude Managed Agents tool call pauses for approval, which can happen under the `auto` permission policy. The event loop is the code that streams the session's events. If no person is watching the run, its answer should be `deny`. A loop that sends `allow` for every paused call is never the right design, whether or not the run is attended.